**Why planning commands prompt despite sandbox auto-allow**

You enabled the sandbox's auto-allow mode, yet Claude Code asks you to approve shell commands while it plans. In plan mode, that is expected when auto mode isn't available to the session or when the `useAutoModeDuringPlan` setting has been switched off (it defaults to on). In either situation, approval is requested for commands that aren't part of the built-in read-only set. Interactive terminal sessions with bypass permissions available match an earlier rule and can run planning commands unprompted.